A legal operations manager at a hotel chain wants to know what background Claude reads when it evaluates an incoming threat letter, since a good assessment depends on the company's own history and appetite for risk.

The `/demand-received` skill in the litigation-legal plugin of Anthropic's claude-for-legal repository tells Claude to load two files besides the letter itself:

```
~/.claude/plugins/config/claude-for-legal/litigation-legal/matters/_log.yaml
~/.claude/plugins/config/claude-for-legal/litigation-legal/CLAUDE.md
```

The first, `_log.yaml`, is the matter log, scanned for related matters in the portfolio cross-check. The second, `CLAUDE.md`, supplies three things. Risk calibration feeds the merit assessment. The dispute landscape shows whether the sender is a frequent adversary. Demand-letter practice sets the house tone and response defaults. These are the two files she should check when asking what context a triage draws on.